The AI Fluency for Students course on Claude Academy assigns AI the role of coach or tutor and rules out the role of substitute player. The student stays in the driver's seat, and the AI challenges and supports them. The stated aim is to use AI in ways that strengthen the student's knowledge and critical thinking skills, not weaken them.